The launch-your-agent interview guide handles event-driven runs, such as when a customer signs up, a PR opens or an email arrives, by having the founder's app call the Claude Managed Agents API. The call comes from the app's own webhook handler and either creates a session or uses `deployments/run`. Claude Managed Agents webhooks work in the other direction: they notify the founder's app about session lifecycle.